Marcus is writing several rules for his project with the hookify plugin, and he wants their identifiers to say at a glance what each one does.

The field in question is `name`, which every hookify rule must include in its YAML frontmatter as a unique identifier. The writing-hookify-rules skill in Anthropic's claude-plugins-official repository sets three conventions for it. Names use kebab-case, meaning lowercase words joined by hyphens. They should be descriptive and action-oriented. They should begin with a verb such as warn, prevent, block, require or check.

The skill's own examples follow this form: `warn-dangerous-rm` and `block-console-log`. For a rule that warns about recursive deletes, Marcus would write:

```yaml
name: warn-dangerous-rm
```

Since the name must be unique, each of his other rules needs a different one.